Conductor's MCP server, listed under plugins in the Claude marketplace, includes tools for content briefs and for drafts. The content brief tools are `create_content_brief`, `get_content_brief_insights` and `update_content_brief_insights`. The draft tools are `generate_draft_content`, `get_draft`, `list_drafts` and `update_draft_content`. Two further tools named in the Conductor listing are `get_content_score` and `update_comparison_pages`.